**Q: We chose Amazon Bedrock Mantle as the provider in Claude Desktop on 3P. We already allow `bedrock-runtime.<region>.amazonaws.com`, so inference is covered, isn't it?**

That host belongs to the Amazon Bedrock provider, and Mantle has its own. With Amazon Bedrock Mantle, Claude Desktop on third-party (3P) sends model inference to `bedrock-mantle.<region>.api.aws`. The name ends in `api.aws`, so a firewall rule written for `amazonaws.com` hosts won't cover it.

If you have set `inferenceBedrockBaseUrl`, the host of that URL replaces `bedrock-mantle.<region>.api.aws`, and you allow that host on the perimeter firewall for inference. Conversation content goes to whichever of the two is in use.